# Code review: a GitHub Actions federation rule for the Claude API

A pull request proposes this body for the beta endpoint `POST /v1/organizations/federation_rules`, which creates a rule that exchanges an external OIDC token for an Anthropic OAuth access token. The issuer is GitHub Actions, and the script authenticates with an OAuth token.

```json
{
  "issuer_id": "fdis_01SDCCSbTxrXDpWc1phhtcfK",
  "name": "ci-runner",
  "match": { "subject_prefix": "*", "audience": "ci" },
  "oauth_scope": "org:admin",
  "target": {
    "service_account_id": "svac_01SDCCSbTxrXDpWc1phhtcfK",
    "type": "service_account"
  },
  "attributes": { "owner": "claims.repository_owner" }
}
```

**The `match` is insufficient.** It must contain `claims`, `condition`, or a `subject_prefix` that is more than a wildcard. `audience` alone does not qualify, and adding an `iss` claim equal to the issuer's `issuer_url` would not help. Any fields you do populate must all pass.

**No tenant is pinned.** GitHub Actions is a well-known shared issuer, like GitLab, Buildkite, Terraform Cloud and Google. Rules on these must constrain tenant identity through an identity-bearing claim, a tenant-pinning prefix such as `repo:YOUR_ORG/...`, or a CEL condition on an identity claim. A suggested replacement follows:

```json
"match": { "condition": "claims.repository_owner == 'YOUR_ORG'" }
```

**The scope is not one this caller can count on setting.** With an OAuth token, the space-separated `oauth_scope` can be `workspace:developer` or `workspace:inference`. Setting `org:admin` may need a Console session.

**`attributes` must go.** It is not yet supported, and a non-empty value is rejected with 400.

**No workspace is given.** All five required parameters are present: `issuer_id`, `match`, `name`, `oauth_scope` and `target`. However, `workspace_id` is also required unless `applies_to_all_workspaces` is true. `description`, limited to 2000 characters, and `token_lifetime_seconds` can stay out.